**Q: I figured I need an Anthropic API key before I can test anything with the Python MCP tutorial client. Can I try my server without one?**

You can test the connection without a key. In the Model Context Protocol (MCP) Python client tutorial, `main()` connects to the server first and looks for `ANTHROPIC_API_KEY` only afterwards, so the client still connects and lists the server's tools. What you don't get is the chat loop, since `main()` prints a hint and returns before starting it:

```python
await client.connect_to_server(sys.argv[1:])

# Check if we have a valid API key to continue
api_key = os.getenv("ANTHROPIC_API_KEY")
if not api_key:
    print("\nNo ANTHROPIC_API_KEY found. To query these tools with Claude, set your API key:")
    print("  export ANTHROPIC_API_KEY=your-api-key-here")
    return

await client.chat_loop()
```

To query the tools with Claude, get a key from the Claude Console and set it.